**Q: We're about to build internal tooling on top of the Claude API's tunnel endpoints. I assume Anthropic will give us a deprecation window before anything changes, as with a stable API?**

Don't count on one. The Tunnels API, which creates MCP tunnels through `POST /v1/tunnels`, is in research preview and may change without a deprecation period. Tooling that depends on its current request or response shape could need updating without that window.

The preview status also shows up in how you call it. The Tunnels API requires a beta header on its requests, `anthropic-beta: mcp-tunnels-2026-06-22`, so build that exact value into your client.